An ambiguous finding is settled in different directions depending on its tier: at the page tier the call leans toward paging, and at the log tier it leans toward logging. Anything under the page tier is added to `lessons.md` so that it appears in the morning log. The fictional webshop ONCALL.md in Anthropic's oncall-kit repository sets out this handling and attributes the tie-breaking principle to CLAUDE.md rule 3.